A newly hired paralegal, Léa, logs in with her work account from Claude Desktop, yet the firm's LiteLLM gateway turns her away while longer-serving colleagues get through. The administrator, Sam, checks LiteLLM and finds no entry for her.

This follows from how LiteLLM treats users in Claude Desktop gateway single sign-on. With `enforce_rbac` set to `true`, LiteLLM refuses a token that doesn't identify a user, and LiteLLM also rejects a user who has no LiteLLM user record. The firm uses Microsoft Entra ID, with these settings:

```yaml
general_settings:
  enable_jwt_auth: true
  litellm_jwtauth:
    user_id_jwt_field: oid
    enforce_rbac: true
```

Sam has two options. He can create each record with the user's `oid` value as its user ID, or `sub` if the provider is Okta. Alternatively, he can set up the creation of user records at first sign-in. This step belongs to LiteLLM only and is skipped for other gateways.